`claude-code-desktop` is the default OpenTelemetry `service.name` for sessions in the desktop app's Code tab, a change made in Claude Code 2.1.332 (November 25, 2026). The earlier name was `claude-code`. Administrators should update telemetry filters keyed on `claude-code`, or set `OTEL_SERVICE_NAME` to keep the old name.

```
OTEL_SERVICE_NAME=claude-code
```